**Q: Who is allowed to make a Console Admin API key? I assumed anyone with a Claude Console login could.**

A login isn't enough. Two conditions have to be met. First, there must be an organization: an individual Claude Console account can't create an Admin API key, so a solo user who wants the Admin API has to set up an organization. Second, the person creating the key needs the admin role in that Claude Console organization.

A teammate who belongs to the organization under some other role therefore can't create the key. Once both conditions hold, the key is created at `platform.claude.com/keys/admin-keys` and manages the organization it was created in.